**Work from your own channel (Claude Tag use case)**

"Work from your own channel" is a Claude Tag use case open to anyone who works with Claude in Slack through `@Claude`. Claude does three things in it: it answers scratch questions, it digests channels that the user doesn't follow, and it chases the things that the user said they would do. No connection (a tool an admin links for the channel) is needed. An issue tracker or GitHub is an optional addition.